A user who asks for an all-round assistant on Claude Managed Agents (beta) has not described a job that needs the web. Broad scope alone does not justify web access, so the agent should be created without it, and the user should be told how to enable it later. Anthropic's minimal Java example follows this default by turning off both web tools. The test for changing that is narrow: the job description itself must call for the web before `enabled` becomes true on `web_fetch` or `web_search`.